# Worked example: reading a SubagentStop payload in Claude Code

An `Explore` subagent has just finished responding, so Claude Code runs the `SubagentStop` hook and passes it this JSON:

```json
{
  "session_id": "abc123",
  "transcript_path": "~/.claude/projects/.../abc123.jsonl",
  "cwd": "/Users/...",
  "permission_mode": "default",
  "hook_event_name": "SubagentStop",
  "stop_hook_active": false,
  "agent_id": "def456",
  "agent_type": "Explore",
  "agent_transcript_path": "~/.claude/projects/.../abc123/subagents/agent-def456.jsonl",
  "last_assistant_message": "Analysis complete. Found 3 potential issues...",
  "background_tasks": [],
  "session_crons": []
}
```

Beyond the common input fields, the event supplies `stop_hook_active`, `agent_id`, `agent_type`, `agent_transcript_path` and `last_assistant_message`. Suppose the handler must save what the subagent did and what it concluded.

**What it did.** Two paths appear. `transcript_path` ends in `abc123.jsonl` and is the main session's transcript. The subagent's own record is at `agent_transcript_path`, inside a nested `subagents/` folder, so that is the file to open.

**What it concluded.** `last_assistant_message` carries the text of the subagent's final response. An exception applies on Claude Code v2.1.271 or later: a subagent running with the `SubagentHandback` tool delivers its report through that tool before it stops. The field then contains just the closing text, if there is any. To capture the report, match `SubagentHandback` in a `PreToolUse` or `PostToolUse` hook and read `tool_input.message`.

**What the arrays describe.** `background_tasks` and `session_crons` are the arrays that Stop hooks also receive. Both are scoped to the parent session, so the empty values above describe the parent session and not subagent `def456`.